The builder of a museum audio-guide writer finds one request where the large system prompt and tool list were read from cache, yet the back half of the conversation was not. Is there a system-message trick that repairs this, like the ones for tools and effort?

One cause that fits the pattern is a dropped thinking block, a block of Claude's reasoning from an earlier turn. The Claude API drops one on a request when, for example, it is replayed to a model that can't read it, or a history-editing check results in `drop_block`. The messages cache changes from that block's position onward. The tools and system caches stay intact.

No cache-preserving form exists for a dropped block. What the app can control is how it replays history: thinking blocks that the receiving model can read, passed back unchanged, keep the prompt cache intact.